**Q: Won't the MCP tunnel setup container figure out the workspace from my federation rule? Mine is scoped to our staging workspace on Claude Platform.**

Don't count on that. The setup component for MCP tunnels (research preview, Docker Compose with programmatic access) uses your organization's default workspace unless told otherwise. Because your Workload Identity Federation rule is scoped to a non-default workspace, export its ID along with the other identifiers:

```bash
export ANTHROPIC_FEDERATION_RULE_ID=fdrl_...
export ANTHROPIC_ORGANIZATION_ID=00000000-0000-0000-0000-000000000000
export ANTHROPIC_WORKSPACE_ID=wrkspc_...
```

The choice also determines where the tunnel lives. If you leave `TUNNEL_ID` unset so that setup creates the tunnel, it is created in the workspace that setup is using.